**How far can Claude go with Excel models, and can I trust the result as is?**

Ten years of building models here. What can it really do in a spreadsheet?

**Answer:** Claude for Financial Services can build financial models in Excel, including DCF (discounted cash flow), LBO (leveraged buyout) and comparables analyses. It writes formulas and lays out spreadsheets with proper formatting. On workbooks you already have, it can analyze a complex model, pull out insights, and review it to help spot formula errors. It can also build a simple, well-structured model to validate the assumptions in a more complex one.

Don't treat the output as final, though. Excel models may need manual review and adjustment where the formulas are complex, so check those yourself.